**Does going through Bedrock or Google Cloud shield SDK code from the new Claude API version?**

No. A cloud client inside an upgraded Anthropic SDK sends the same API version as the rest of that SDK, and for the new major releases that version is `2026-10-21` rather than `2023-06-01`. The breaking changes of that version apply in full: parameters it removed and field names it retired are gone from the SDK's types, and the `ant` CLI loses them from its flags and output. One limit concerns Amazon Bedrock, which offers `2026-10-21` only for Claude 4.7 and later. The value travels in the `anthropic-version` header.